`--dangerously-skip-permissions` is a Claude Code flag whose reach over protected paths widened in two releases. Version 2.1.121 stopped it from prompting for writes to `.claude/skills/`, `.claude/agents/` and `.claude/commands/`. Version 2.1.126 extended the bypass to writes to `.claude/`, `.git/`, `.vscode/`, shell config files and other previously protected paths. One limit remained: catastrophic removal commands still prompt as a safety net.

```bash
claude --dangerously-skip-permissions
```